When a sports-statistics site first set up its match-recap writer on Claude Opus 4.5, the developer pointed it at a single-region address on Claude Models on Google Cloud (Google managed). Now he wants Claude Opus 5.6 and intends to change only the model name in the config.

The address has to change too. On the Google managed offering, regional endpoints don't serve Claude Opus 5.6, so the recap writer must use a global or multi-region endpoint. This step applies to migrations from Claude Opus 4.6, Claude Opus 4.5, and Claude Opus 4.1.

The model ID on this platform is `claude-opus-5-6`. With the endpoint and ID in place, the requests still need review: coming from Claude Opus 4.5, thinking is always on, and Claude Opus 5.6 rejects thinking budgets, sampling parameters, and prefill (a prefilled assistant turn at the end of `messages`).